Say an auditor notes thirty small departures from ideal practice in a Claude API eval, and three of them affect the comparison that the user needs to make. Reporting all thirty hides the three. The test for including an item is whether it matters to the decision at hand. What passes that test, usually a handful of findings, forms the content of the eval audit report.